**List-price cost of four mid-conversation changes, by model**

System prompt edits, system messages, and effort changes were priced by Anthropic on October 20, 2026. Figures are USD for the prompt side of one Messages API request on a 101,000-token conversation in the 5-minute cache.

| Change | Claude Fable 5.1 | Claude Opus 5.5 | Claude Sonnet 5.5 |
| --- | --- | --- | --- |
| System prompt edit | $1.26 | $0.50 | $0.25 |
| Mid-conversation system message | $0.026 | $0.020 | $0.010 |
| Top-level effort change | $1.02 | $0.41 | $0.20 |
| Per-message effort change | $0.025 | $0.020 | $0.010 |

Costs came from the `usage` fields at list prices.